In traditional code review, a pull request waits for a person to read all of it, quality varies with that reviewer's load, and the backlog grows while the author chases. Moving human attention up a level, to judging intent and risk, is the goal of putting Claude in the PR review loop, as the AI-native SDLC playbook describes it. Claude runs the same review passes on every pull request, checks them against organizational policy, and orders its findings by severity. It also receives reviews, responding to comments on the pull requests it authored.